# Decision guide: will this tool be available in my Claude Desktop SSH session?

In an SSH session, Claude Code runs on a remote machine while Claude Desktop stays on your computer. Whether a tool follows you there depends on where it is configured. Find your case below.

**It's a connector from your Claude account.** Connectors work as long as Desktop is connected to the remote machine. A task that depends on one needs that connection to stay up.

**It's an enabled user-scope plugin, or a plugin or skill from your Claude account.** Desktop copies most of these to the remote machine. Check the session's list of omitted plugins to see which plugins were left out. The files are copied exactly as they are, so any secret inside them goes along.

**It's an MCP server in `claude_desktop_config.json`.** Most of these servers start on the remote machine rather than on your computer. Install the command that each server runs on the remote machine. Desktop sends the servers' arguments and their `MCP_` environment variables to that machine.

**It's an MCP server in `~/.claude.json` or a project's `.mcp.json`.** Desktop copies nothing from your computer here. Add the server to the same file on the remote machine, install its command there, and start a new session.

The two kinds of MCP server share one chore and differ on another: both need their commands installed remotely, but only the `~/.claude.json` and `.mcp.json` servers must be added by hand.

> **Warning:** Keep secrets out of plugin files, skill files, and the arguments and `MCP_` variables of servers in `claude_desktop_config.json`, unless you trust the remote machine with those secrets.